The nda-review skill in Anthropic's commercial-legal plugin lists five carveouts, or exceptions to confidentiality, typically present in an NDA. They cover information that is or becomes public other than through breach, information the receiving party already had, information independently developed without reference to the confidential information, information received from a third party without restriction, and information required to be disclosed by law or court order, with notice to the discloser where legally permitted. The team's playbook determines which carveouts are required, what wording variations are acceptable, and what happens when one is missing.